Picture two Model Context Protocol (MCP) servers. The first is an issue tracker hosted at a URL, and you only want Claude to call its tools. The second runs on your own machine and also offers prompts and resources. These call for different approaches. For the local one, or whenever you want finer control of the connection through the base Anthropic SDK, you run the client yourself and use the SDK's client-side MCP helpers. The hosted, tools-only server needs no client code: list it in the `mcp_servers` parameter of the Messages API, which is the beta MCP connector.